An inventory bug, as the Claude Code Migration Kit's `RULEBOOK.md` template uses the term, is a site missing from `migration/inventory.tsv`, the file where implementers look up per-site decisions. The implementer who hits one is told to flag it, apply the UNKNOWN rule and keep moving. The UNKNOWN rule means translating to the most conservative representation the target language offers and marking the spot `TODO(port):` with the open question.